If your bucket uses `safeguards-data/`, the prefixes beneath it, such as `slab/`, `slab-manifest/`, and `media/`, are handled like the same prefixes at the top of the bucket. This applies to Amazon S3 buckets used as customer-owned storage for Enterprise Frontier Safeguards (EFS, in beta). The rules for what removes data and for what protects object versions both carry over unchanged.